Resumable Messages is a beta feature that a Claude Messages API request can enable. With it enabled, two streaming cases have their own recovery steps. The first is a stream that reaches `max_tokens` or the server timeout: it ends with a stop reason and can be resumed if the `message_delta` event has a resumption token. The second is a stream that fails on a request that sent a resumption token, which is handled by sending that request again with the same token.